Following a colleague's Linux notes, a music teacher who codes a sheet-music transposer tries to create `/workspace` on her iMac. `mkdir` refuses.

The macOS root volume is read-only, so that directory can't be made there. For a Claude Managed Agents self-hosted worker (beta), the `ant` CLI process that runs the agent's tool calls on her Mac, a directory inside her home folder takes its place:

```bash
mkdir -p ~/workspace
ant beta:worker poll --workdir ~/workspace
```

On the Claude API, she exports `ANTHROPIC_ENVIRONMENT_KEY` and `ANTHROPIC_ENVIRONMENT_ID` before starting it.

Her agent uses skills, which the worker downloads when it claims a session, so one more step applies. She adds the directory's full path to the agent's system prompt. This command prints the path to paste:

```bash
echo ~/workspace
```